**Q: Zoom plugin, distributed meeting fallback design. What are the main ideas?**

The distributed meeting fallback architecture in the partner-built Zoom plugin (GitHub repository anthropics/knowledge-work-plugins) rests on five core considerations:

1. **Separation of planes** keeps REST meeting commands apart from webhook event handling.
2. **Idempotency and dedupe** use a key on each create request and a stable key on each webhook event to catch repeats.
3. **Token isolation** puts tokens behind a central broker with a distributed lock.
4. **Backpressure and queueing** route webhook events and meeting commands through queues.
5. **Fallback mechanisms** cover retries, a circuit breaker and a reconciliation poller.

The plugin recommends this design for high-volume Zoom meeting creation with resilient event processing.